**Adjusting one Claude Managed Agents session's tools without a new version**

Suppose a single session needs different permission policies, or different domain lists for its web tools, while the versioned agent stays as it is. Interrupt the session if it is running, since the change is accepted only in the `idle` state, then send the complete new value, because it replaces the old one in full. No other session is affected and no agent version is created. Claude Managed Agents supports this as a mid-session update of these session fields:

```
agent.tools
agent.mcp_servers
```